Three questions come up when managing cost in a Claude Enterprise organization on usage-based billing. The point at which usage pauses is fixed by spend limits. The speed at which members arrive there depends on model settings, such as the default model and effort level. A paused member's route to continuing is a spend limit increase request. Some organizations pick models centrally, while others let members choose as part of learning to work well with Claude. Together these make up the Claude Enterprise spend controls.